# Design note: model choice for a no-thinking classifier on three platforms

**Goal.** One ticket classifier, built on the Messages API, has to run on the Claude API, on Amazon Bedrock and on Microsoft Foundry (hosted on Azure). Measurement showed the task was still too slow at `low` effort, so thinking, Claude's reasoning ahead of an answer, will be turned off.

**Candidate models.** Support for thinking off differs by platform:

- The Claude API allows it on Claude Opus 5, Opus 4.8, Opus 4.7, Opus 4.6, Opus 4.5, Sonnet 5.5, Sonnet 5, Sonnet 4.6, Haiku 5.5 and Haiku 4.5. That same list holds for Amazon Bedrock (bedrock-runtime), Claude Platform on AWS, Claude Models on Google Cloud (Anthropic managed and Google managed) and Microsoft Foundry (hosted on Anthropic).
- Amazon Bedrock, a separate entry from bedrock-runtime, allows it on Claude Opus 5, Opus 4.8, Opus 4.7, Sonnet 5.5, Sonnet 5, Haiku 5.5 and Haiku 4.5.
- Microsoft Foundry (hosted on Azure) allows it on Claude Opus 5, Opus 4.8, Sonnet 5.5, Sonnet 5, Haiku 5.5 and Haiku 4.5.

The Azure-hosted list is the intersection of all three, so the model must come from those six.

**Decision.** Use Claude Haiku 5.5 with `thinking.type` set to `disabled` and effort at `high` or lower, which that model requires.

**Rejected option.** Managed Agents was considered and dropped. Thinking there is permanently on, and effort is the substitute control.

**Known risk.** A later move to a model that always thinks, such as Claude Sonnet 5.6, would break the request. The migration path is `low` effort.